**Reviewing an admin's rollout plan for a Claude Enterprise organization**

An admin on a Claude Enterprise plan drafted this plan and asked for comments:

> A. Turn on the new feature for the organization on Monday.
> B. Later that week, create custom roles and groups and switch people to the Custom role.
> C. Enter a monthly spend limit on each of the 60 support agents, one at a time.
> D. Create a pooled budget for the support group on the 15th and expect it to include spend since the 1st.

**On A and B: the order is reversed.** Custom roles need to exist, groups need those roles assigned, members need to be in the groups, and their roles need to be Custom before the feature is enabled for the organization. Enabling it on Monday opens a short period during which some members could use it under the role they held before.

**On C: a group spend limit does this job.** A group spend limit is a per-user monthly limit set once on a group and applied to each of its members, so there's no need to edit 60 accounts. Individual limits also have a side effect here. An individual limit takes precedence over any group limit, so agents given one would be governed by it even after the group gets a limit.

**On D: the expectation is wrong.** A pooled budget is one shared monthly budget for a group. It begins counting spend only from the point it is created, so usage from the 1st to the 15th isn't included. It resets each month.